**Rewinding after coming back to an earlier Claude Code session**

You can leave a Claude Code session, resume it later, and still undo file edits that Claude made before you left. This works because the restore points for edited files are stored with the conversation itself. In the resumed session, run `/rewind` to open the rewind menu and pick a point to act on. The stored restore points are called checkpoints, and they depend on file snapshots that the retention sweep has not yet deleted.